Message bus and shared state are two of the five designs covered in Anthropic's April 10, 2026 post "Multi-agent coordination patterns: Five approaches and when to use them." In a message bus, agents publish and subscribe to events through a router. In shared state, agents read and write a persistent store directly. The post says that both support complex multi-agent coordination, and it separates them with one question: whether work flows as discrete events or accumulates into a shared knowledge base.